Sofia inherited a Claude Desktop deployment on an LLM gateway at a biotech startup. Searching the configuration, she finds nothing about asking the model provider to vet Claude's actions and assumes that it must be disabled. She also wonders whether switching it off would last.

The setting is **Server-side Auto mode checks**, with the key `inferenceGatewayAutoModeServerChecks`. While it is on, sessions ask the provider to review Claude's actions for Auto mode, in which risky actions get blocked. An unset key means on, so Sofia's sessions already request the review.

Turning it off does not stop those requests permanently. Claude Code's built-in safety check ends for all organizations on February 16, 2027. After that, Claude Desktop 19.9903.1 or later asks the provider for the review even when the setting is off.